**Q: `Grep` found matching lines, yet `numFiles` is 0 and `filenames` is empty. I figured those were always filled in. What am I missing?**

You are most likely in content mode. The Python Agent SDK's `Grep` tool returns one dict shape for every output mode, but which optional keys appear depends on the `output_mode` input. The `mode` key names the mode that was used.

In content mode, `numFiles` is always 0 and the matching lines are in `content`. `filenames` holds matching files only in `files_with_matches` mode and is empty in the other two. In count mode, `content` carries per-file counts instead of lines. Branch on `mode` before deciding which key to read, and don't treat `numFiles` of 0 in content mode as no matches.